**Q: Round three of my Claude hillclimb is only partly graded. Should my hand-made progress page wait, hide that round, or get a fresh dated copy?**

Keep a single file and label the unfinished round. A custom page for a hillclimb or eval (any HTML you build in addition to the builder's `report.html`) is regenerated in place whenever a step or round finishes, so don't produce a new file per step. A round that is still running carries an `N/M cases` label: with 18 of 40 cases done, it reads `18/40 cases`. As rounds pile up, keep the page readable by collapsing anything long by default, such as a large diff. These are defaults, so adapt them to your data and to what your readers want.